**A metadata mismatch that halts OAuth sign-in in Claude Desktop**

Sign-in to a managed MCP server stops when the authorization server's URL differs from the identity that the server declares about itself. Claude Desktop finds that declaration in one of two well-known documents, `/.well-known/openid-configuration` or `/.well-known/oauth-authorization-server`. Operators also need an authorization endpoint served over `https`. The metadata field to compare with the authorization server's URL is `issuer`.